**Turning a Python function into an MCP tool**

To make an ordinary function available to Claude through an MCP server, a developer gives it a tool name and a description and has it registered with the server. Version 1 of the MCP Python SDK does both in one step, with no separate registration call: a decorator above the function. That decorator is `@mcp.tool`, where `mcp` is a `FastMCP` server and `Field` comes from pydantic. In this example, `docs` is an in-memory dictionary of documents.

```python
@mcp.tool(
    name="read_doc_contents",
    description="Read the contents of a document and return it as a string."
)
def read_document(
    doc_id: str = Field(description="Id of the document to read")
):
    if doc_id not in docs:
        raise ValueError(f"Doc with id {doc_id} not found")

    return docs[doc_id]
```